Restricting outbound traffic from a self-hosted sandbox is done in your own infrastructure. With Claude Managed Agents (beta), an environment created with `config: {type: "self_hosted"}` runs `bash`, file operations and code in your container, so egress from that container is yours to manage. A developer moving from a cloud environment may look for the host allowlist used there. That allowlist, `allowed_hosts`, belongs to the environment's `networking` block, and `networking` does not apply to the `self_hosted` type.